Letting a server ask its client for an LLM completion is demanding to implement correctly in the Model Context Protocol (MCP). It takes approval by a human in the loop, logic for choosing a model, handling of security considerations, and the tool loop support required since SEP-1577. The feature dates from the November 2024 specification, yet few clients had taken it up. It is named Sampling, and SEP-2577 (created 2026-04-14) cited those problems in deprecating it.